**Q: First time using the Claude Messages API. How do I let Claude read URLs, and are options like citations top-level request fields?**

Add a `web_fetch` tool to the request's `tools` array. That enables the web fetch tool, which retrieves full content from webpages and PDF documents. Its options belong on the tool definition itself, so `max_uses`, domain lists, `citations` and `max_content_tokens` all go there. In the Python SDK:

```python
client = anthropic.Anthropic()

response = client.messages.create(
    model="claude-opus-5-6",
    max_tokens=4096,
    messages=[
        {"role": "user", "content": "Summarize https://example.com/article"}
    ],
    tools=[
        {
            "type": "web_fetch_20250910",
            "name": "web_fetch",
            "max_uses": 5,
            "citations": {"enabled": True},
        },
    ],
)
```

The type `web_fetch_20250910` selects the basic fetch version. The URL appears in the user message, which is one of the places that web fetch accepts URLs from by default.